Sensitivity analysis in the `creating-financial-models` skill, part of Anthropic's claude-cookbooks repository, tests how key assumptions affect a valuation and identifies the critical value drivers. It takes three inputs: a base case model, the variable ranges to test and the key metrics to track. Four outputs are listed for it: sensitivity tables showing value ranges, a tornado chart that ranks the key drivers by sensitivity, break-even analysis, and charts showing relationships.